There are two places to obtain the token for an MCP tunnel on Claude Platform (research preview) deployed with Docker Compose. If you provisioned the tunnel by hand, use the string copied from the tunnel detail page in the Claude Console. If you installed with programmatic access, the token sits in `data/tunnel-token` in the deployment directory, and `$(sudo cat data/tunnel-token)` reads it. Either way, the result is exported on the host as the environment variable `TUNNEL_TOKEN`.